**Briefing: the LinkedIn Posts Skills - Automations.app plugin**

*What it is.* LinkedIn Posts Skills - Automations.app is a plugin listed on the Claude marketplace at claude.com. It packages 12 skills for LinkedIn organic posts, meaning ordinary posts as opposed to paid advertising. The listing names the areas they cover as editorial planning, thought leadership, tutorials, case studies, launches, carousels, media, polls and analytics.

*How it is built.* The listing describes the plugin as "Instruction-only, no built-in network client or telemetry." In other words, it supplies instructions, and it includes no component of its own for making network requests or for reporting usage data. Two cautions follow that statement. The AI host in which the user runs the skills may process inputs remotely. Optional tools that have been authorized may also send queries or report parameters to providers.

*Two examples of what it includes.* The `linkedin-founder-point-of-view` skill handles thought leadership. It drafts an evidence-led post for a personal LinkedIn profile, and its material must be either the author's real experiences or opinion that is clearly attributed.

For carousels there is `linkedin-document-carousel-outline`. Its output is an outline, arranged slide by slide, for a LinkedIn document post or a PDF carousel. Each outline is meant to convey one useful professional concept, and to do so with accessible text and evidence.

Both descriptions mention evidence. They differ in format and purpose: the first produces a drafted post expressing a point of view on a personal profile, while the second plans a sequence of slides explaining a single concept.